**What a gateway should return when someone's budget runs out**

Tomasz, a backend developer, is adding per-person spending caps to the LLM gateway that his company's Claude Desktop users connect through. He has written the check that stops a request once the cap is hit, and now he must decide what to send back so the employee reads his team's explanation.

Claude Desktop expects HTTP status `402` with the message inside a Messages API error body:

```json
{
  "type": "error",
  "error": {
    "type": "billing_error",
    "message": "You reached your monthly spend limit of $500. Ask your manager for an increase."
  }
}
```

His text goes in `error.message`. The Claude and Code tabs then display it in a **Billing issue** card, below the app's own explanation; the Claude tab does so from version 4.4212.0. With `429`, `401`, `403` or `400`, users can see a general error or a card about a different problem.